**Role updates fail with 400 while invites succeed. Is the Admin API broken?**

*Claude Enterprise org, one key with `write:members`. Sending invites is fine, but changing a role never is. We sign in through an identity provider.*

Check what your identity provider controls, because each area of control blocks a different Admin API write:

| The identity provider handles | Setup | Write that returns 400 |
| --- | --- | --- |
| Provisioning users automatically | JIT or SCIM | Invite creation |
| Roles | Advanced SSO or advanced SCIM provisioning | Role updates |
| Membership | SCIM provisioning | Member removals |

Your pattern matches the middle row: the provider manages roles but does not provision users automatically, as with advanced SSO. In that setup a role update returns 400 even though the key's scope is correct.